**The architecture of the Agent Battle event server**

Agent Battle is a 45-minute hands-on workshop on Claude Managed Agents, published as an unmaintained demo in Anthropic's GitHub repository anthropics/cwc-workshops. Each participant configures an agent, and Anthropic's cloud runs it and drives a local Minecraft bot over MCP. The shared infrastructure for a session is the event server in `agent-battle/event`, a single process that supplies the leaderboard, the admin panel, the API, a wiki MCP server and the relay to the bots.

Three of its paths handle display and data. The root path `/` serves the cast view, the page meant for the projector, which combines the leaderboard, the bot chat and a how-to-join panel. The web admin panel lives at `/admin`. Under `/api/*` sits the leaderboard API, covering achievements, costs and narration. A liveness probe answers at `/healthz`.

Two further paths speak MCP. At `/wiki/mcp` the server hosts a Minecraft-wiki MCP server, which the README calls "the opt-in participant lever." At `/p/<key>/mcp` each participant has a bot MCP endpoint of their own.

The relay connects that endpoint to the bot. A bot dials out to `/relay/ws` and holds an outbound WebSocket, and the cloud agent reaches the bot at `/p/<key>/mcp`, relayed over that socket. Participants never create tunnels, and the event server is the only component that needs a public URL.

The README states that one small instance comfortably handles a 100-participant event. Each bot accounts for one WebSocket, tool calls are small JSON messages at roughly 1–10 per minute for each running agent, and browsers poll the cast view every 2–10 seconds.